Marcus, a legal billing analyst, spot-checks a handful of invoices from each firm and compares totals against a budget export. He suspects problems sit in the invoices he never opened.

Claude Cowork can run the outside counsel review against live systems through two connectors, links that let Claude work directly with a tool. The iManage connector supplies matter files, budgets and invoice history, so the variance check, the comparison of spend to budget, runs against the system of record. The NetDocuments connector supplies matter workspaces and billing detail, so off-pattern entries are checked against the company's billing guidelines instead of a sample. Marcus adds the connector for the tool he wants Claude to use, then asks Claude to pull the firm's billing and matter data from the connected matter system.